"SDK initializes but join fails" is the first entry in the Zoom plugin's troubleshooting guide for the Zoom Meeting SDK on Electron, published in the anthropics/knowledge-work-plugins repository. It gives three checks. The developer should verify that the auth callback reported success before the app attempts to join, validate the format of the meeting number and passcode, and confirm the role and the host-specific fields used for the start flow.